**Updating an MCP server's tools without reconnecting Claude Code**

An MCP server may change the tools, prompts or resources it offers while Claude Code is connected to it. Since version 2.1.0, Claude Code allows such dynamic updates with no need to reconnect to the server. The mechanism behind this is the MCP notification named `list_changed`, which that release began supporting.